The Slack administrator at a healthcare company has a request from the ops team for an AI helper. She is willing to approve it for two channels but doesn't want it appearing across the whole workspace or in private one-to-one chats.

Claude Tag (beta), which brings Claude into Slack as a teammate, leaves those decisions to admins. They choose where it works and what it can reach, which is how healthcare teams can keep it out of channels and systems that hold protected health information (PHI). She can set Claude Tag to be off by default and enable it only in the approved channels. DMs can be disabled. Connectors, the links to outside tools, can be scoped per channel, so each channel gets only the tools she allows there.